**Q: Our MCP server is behind a gateway, so it mostly sees sessions that come and go quickly. Does `--load-connections` in the MCP Inspector reproduce that?**

**A:** It doesn't, because `--load-connections` opens its sessions once and keeps them. Use `--load-churn`. Every worker connects, makes `--load-churn-calls` calls (default `1`), disconnects and starts over. This puts session setup, per-session state and many short-lived sessions under load, which is what a server behind a gateway mostly sees.

Three limits apply. Churn works over HTTP and SSE only, since over stdio each connection would spawn its own server process. It can't be combined with `--load-connections`. Its sessions use stored credentials only, so the CLI's first connection completes any sign-in.